**Stopping an automated Claude tool loop early**

An agent that keeps requesting tools keeps the SDK's beta tool runner looping, since the runner continues until one of Claude's messages arrives without a tool use. Two controls cut the run short. If the decision depends on what you see in a message, put a `break` statement in your loop over the runner, which is allowed on any iteration. If you want a fixed upper bound decided in advance, set the optional `max_iterations`, and the runner ends once it gets there.